A freelance developer had just shipped a booking site built on Next.js, and the client's first complaint was that it "felt sluggish" even though the pages loaded quickly enough. She wanted something she could add to Claude that was aimed at exactly that problem: the sense of lag between a user acting and the interface acknowledging it.

Smooth UX is a plugin in the Claude marketplace made for this. Its author is Thinh Le, and its stated purpose is to make a web app feel responsive. It is intended for React and Next.js front ends, so it matched her stack. The listing carries an "Add to Claude" link, which opens in a new tab and is how she added it before returning to her client's project.